Kenji, a freelance web developer, has spent an afternoon polishing the instructions for an autonomous helper in his Claude Code plugin. He has only a little time left and asks which of the settings at the top of the file deserves it most.

The agent-development skill in Anthropic's plugin-dev toolkit (repository anthropics/claude-plugins-official) answers directly: the required `description` field in the agent's YAML frontmatter is "the most critical field". It defines when Claude should trigger the agent. The skill's reason is that the description is loaded into context whenever the agent is registered, so the harness can decide when to dispatch it.

Kenji should therefore use the field to state the triggering conditions, beginning with "Use this agent when...", then summarize typical trigger scenarios in prose and point to a "When to invoke" section in the agent body.